**The empty string cursor in MCP pagination**

An empty string is a valid pagination cursor in the Model Context Protocol (MCP), version 2026-07-28, and clients MUST NOT treat it as the end of results. This follows from a broader rule: the only thing a client may determine from a cursor's value is whether a non-null value was provided. A list result containing the field below still gives the client a cursor to continue with.

```json
{ "nextCursor": "" }
```